**Unreadable billing information stops a request**

If the Claude API can't establish that a linked customer is billable, it declines to serve the request and charges nothing for it. Requests with no customer as payer aren't exempt: they fail the same way when your organization's billing settings can't be read. In the linked billing beta, the right response is to back off and try again, leaving at least the delay given in any `retry-after` header. The failure arrives as 503 `overloaded_error`.